**A couple of my desktop extensions vanished when Claude Desktop migrated from our cloud provider to Claude Enterprise, though the others came through. What's different about them?**

Check whether they belong to one of two kinds that the migration skips. The first is extensions installed from the extension directory. The second is extensions that have `"type": "uv"` under `server` in their `manifest.json`; this type downloads its Python packages with the uv tool when it is installed. You can add both kinds again in **Settings > Desktop app > Extensions**, provided your organization's extension policy allows them. If an extension originally came from a `.mcpb` file, you need that file to add it back.